"Frontend Issues" is one of the problem types in the Debugging Guide of anthropics/riv2025-long-horizon-coding-agent-demo, an archived AWS re:Invent 2025 demo repository. It covers two symptoms. When state is not updating, the coding agent checks whether code creates new objects or mutates existing ones, verifies the dependencies in `useEffect`, and looks for missing state setters. When a component is not rendering, the agent logs its props and state:

```javascript
console.log('[ComponentName] Rendering with props:', props);
console.log('[ComponentName] Current state:', state);
```